A CA certificate that is attached to a tunnel has its own object type in the Claude API. Fetch such a certificate by ID through the Get Tunnel Certificate endpoint, and the response comes back as a `BetaTunnelCertificate` object. Since that endpoint is part of the research-preview Tunnels API, the request must send `anthropic-beta: mcp-tunnels-2026-06-22`, and the API can change with no deprecation period.